Elena's app shows a special banner when the agent hits a usage limit. To detect those cases she keeps a hand-copied list of how the messages begin, and she has to remember to update the list herself.

The Claude Agent SDK for TypeScript exports such lists. Version 0.3.211 added rate-limit message prefix buckets, namely `USAGE_LIMIT_ERROR_PREFIXES` and its siblings, for classifying rate-limit messages without hand-mirrored lists. A prefix bucket is a group of message openings, so Elena can test an incoming message against the exported prefixes and delete her own copy. One condition matters: the release shipped these as `@alpha` exports. She should note that status where her code uses them and check the banner logic when she upgrades the SDK.